# Test Plan: Checking Tool-Change Requests Before Sending (Python, Vertex)

This plan covers a Python service on Vertex that uses mid-conversation tool changes, the beta feature for adding and removing Claude's tools between turns.

**Test 1: header.** Assert that the beta header is `mid-conversation-tool-changes-2026-07-01`. It is the only header for this feature on Vertex and Bedrock Mantle, and it permits changes by reference only, so also assert that every added tool was declared in `tools[]` beforehand.

**Test 2: model.** Reject Claude Sonnet 5, which lacks the feature. Supported models are Claude Sonnet 5.5 and 5.6, Claude Haiku 5.5, Claude Opus 4.8, 5, 5.5 and 5.6, Claude Fable 5, 5.1 and 5.2, and Claude Mythos 5, 5.1 and 5.2. Confirm separately that the chosen model is available on the platform.

**Test 3: shape.** A change travels inside `messages[]`, as a message with `"role": "system"` whose `content` holds a `tool_addition` or `tool_removal` block. The block's `tool` field names the tool:

```python
{"role": "system", "content": [
    {"type": "tool_removal",
     "tool": {"type": "tool_reference", "name": "get_weather"}},
]}
```

**Test 4: placement.** A system message carrying a `tool_removal` must be directly followed by an assistant message or be the final entry.

```python
def removals_well_placed(messages):
    for i, m in enumerate(messages):
        if m["role"] != "system" or isinstance(m["content"], str):
            continue
        if any(b["type"] == "tool_removal" for b in m["content"]):
            is_last = i == len(messages) - 1
            if not is_last and messages[i + 1]["role"] != "assistant":
                return False
    return True
```

The role orders `user, system` and `user, system, assistant` pass. The order `assistant, system, user` fails, because a user message follows the removal.